Priya maintains an internal logistics assistant. Claude already calls her shipment-lookup function through the Messages API, her code runs it, and answers come back. In production, though, the assistant feels shaky, slow to respond, and more expensive each month, and she doesn't know what to study next.

The Claude Academy course "Tool use with the Messages API", at academy.claude.com/courses/tool-use-with-the-messages-api, is built for developers in her position, whose tool use already functions. It first shows how to make existing tool use reliable, responsive, and cheaper to run. It then covers adding tools that Anthropic provides, such as code execution and web search. A developer who has never written the tool loop by hand should take Claude Platform 101 before it.